**TDD with Claude Code: what are the steps?**

Test-driven development with Claude Code, where the tests are written before the feature code, runs in four steps:

1. **Feed in context.** Show Claude the files relevant to the feature.
2. **Ask for test cases.** Have Claude brainstorm which tests would validate the new feature.
3. **Have the tests written.** You select the most relevant tests from that list, and Claude implements them.
4. **Ask for code that passes.** Claude writes the implementation and iterates on it until all tests pass.

Note your role in step three. Claude proposes candidates, but you pick which ones get written, and those tests become the target the implementation has to meet.